Before adding Claude to a theater's box-office assistant, a developer drafts an HTTP call that reads the pod's token file and posts it to Microsoft Entra. Then she notices that the Python project, which runs on Azure Kubernetes Service with Entra Workload Identity, already includes the Azure Identity client library.

The draft is unnecessary. The library's `DefaultAzureCredential` handles the Entra exchange, reading the same `AZURE_FEDERATED_TOKEN_FILE`, `AZURE_CLIENT_ID` and `AZURE_TENANT_ID` environment variables that her own code would read. She requests a token with the scope `api://<APP_ID>/.default`, where `<APP_ID>` is the client ID of the app registration representing the Claude API audience.

To finish Workload Identity Federation, she supplies that Entra token through the Anthropic Python SDK's `identity_token_provider` (`identityTokenProvider` in TypeScript). The SDK then exchanges it for an Anthropic access token and keeps that token refreshed.